Members of a community theater ask a chat assistant about volunteer shifts, and the stage manager wants each reply tied to the handbook passage behind it. The Go developer already sends retrieved passages to the Claude API as `search_result` blocks, the block type for a developer's own retrieved text, but has filled in only the source, title and text.

Citations are switched on with a field on the block itself. In the Anthropic Go SDK, set `Citations` on the `anthropic.SearchResultBlockParam` to an `anthropic.CitationsConfigParam` whose `Enabled` value is `anthropic.Bool(true)`:

```go
anthropic.ContentBlockParamUnion{OfSearchResult: &anthropic.SearchResultBlockParam{
    Source:    "https://theater.example.com/volunteers",
    Title:     "Volunteer shifts",
    Content:   []anthropic.TextBlockParam{{Text: "Ushers arrive one hour before curtain."}},
    Citations: anthropic.CitationsConfigParam{Enabled: anthropic.Bool(true)},
}}
```

The cited text then arrives on the `Citations` field of each `TextBlock` in the response, where the assistant can read it for display.